**Briefing: templates and reference material for email-agent listeners**

Anthropic's claude-agent-sdk-demos repository contains an email-agent demo, intended for local development only. Its listener-creator skill helps Claude build listeners, the TypeScript files that watch email events and act on them. The skill names four template files as starting points for common cases:

- `templates/ai-classifier.ts` does AI-powered email classification and is the one marked as recommended.
- `templates/urgent-watcher.ts` detects urgent emails with AI.
- `templates/auto-archive.ts` archives newsletters automatically.
- `templates/package-tracker.ts` tracks packages and extracts their status.

The recommendation of the classifier template matches the skill's general stance. Unless a filter is purely identity-based, Claude is told to default to `context.callAgent()`, the context method for AI analysis, in place of hard-coded keyword lists. According to the skill, this approach escapes the brittleness of keyword matching, copes with nuanced language and context, judges urgency and category better, and produces fewer false positives.

Besides the templates, the skill sketches patterns as short sequences. Auto-Archive applies a basic filter, archives the email, marks it as read, and may send a notification. Scheduled runs at a specific time, queries emails, analyzes them, and sends a summary.

When the templates and patterns are not enough, the full specification is `LISTENERS_SPEC.md`, found in the project root. The skill says that it gives complete details on every event type, the full type definitions, how ListenersManager is implemented, advanced examples, and patterns for error handling.